Dropping from two required people to one, and letting Claude approve, whenever Claude's Code Review passes is written as an `override` in a Claude Approvals policy file. Below, `seats: 2` becomes `seats: 1` on the condition `claude/code_review = pass`, while a separate rule holds changes under `.claude/` at two people. This file is the starter policy for GitHub pull requests called "Let Claude approve when Code Review passes".

```yaml
# .claude/approvals.yml
version: 1
mode: observe
rules:
  - purpose: "A change takes two people. When Claude's review passes, one is enough and Claude approves."
    paths: ["**"]
    verdict: { claude: comments, seats: 2 }
    override:
      - { if: "claude/code_review = pass", verdict: { claude: approves, seats: 1 } }
  - purpose: "A change in a .claude folder takes two people."
    paths: ["**/.claude/**"]
    nested: inherit
    verdict: { claude: comments, seats: 2 }
```